**Troubleshooting a Claude Office add-in deployment**

A deployment of the Claude Office add-in can go wrong in several ways: the add-in may be missing, it may fail to connect, or its config may be stale. Admins who use Anthropic's `claude-for-msft-365-install` plugin, from the `anthropics/financial-services` repository, have a command built to diagnose deployment issues of these kinds. That command is `/claude-for-msft-365-install:debug`.